**Decision guide: which MuleSoft MCP server feature fits the question?**

The MuleSoft plugin can be added to Claude from the Claude marketplace, where its tagline reads "Govern, manage, and observe your entire Agent ecosystem." Its MCP (Model Context Protocol) server has several features, and each answers a different question. The feature descriptions below are the listing's claims.

**"What services do we have, without building an inventory by hand?"** Look to Scan. The listing says that it automatically surfaces services across AWS Bedrock, Kong, Apigee, Google Vertex and more, with no manual cataloging. The tool list includes `create_scanner`, whose name points to this area.

**"Where can I look through our APIs, agents, MCP servers and large language models (LLMs) together?"** Discover covers this, offering search and browsing of all four in one place. Two listed tools with "service" in their names, `fetch_services` and `fetch_service_facets`, sit close to this topic.

**"How do we enforce rules on what we already run?"** Govern is the match. It applies and enforces policies across the full landscape, with detection of PII (personally identifiable information), semantic routing and token controls named as examples, and it targets existing infrastructure.

**"What are our services doing, and what do they cost?"** Monitor gives a consolidated view of traffic, cost and performance for every service.

Three other listed tools, `create_omni_gateway`, `get_business_group` and `get_mcp_server_state`, have names that do not map neatly onto one of these questions. The listing does not assign any tool to a feature, so the links drawn here come from tool names only.